A terminal narrower than 110 columns is too small for the live view of changes that Claude Code can show next to the conversation. Width is one of four conditions to check. The others are a Claude Code version of v2.1.287 or newer, a git repository, and fullscreen rendering as the active renderer. All four need to hold before you can use the diff panel that the `/diff` command opens.